**How can my SessionStart hook tell which agent Claude Code was launched with?**

Read the `agent_type` field from the hook's input. Claude Code 2.1.2 (January 9, 2026) added `agent_type` to SessionStart hook input. There is one condition to code around: the field is populated if `--agent` is specified. A session launched with that flag gives your hook an agent type to branch on. For a session launched without `--agent`, don't assume a value will be there, and give your hook a path for that case. Installations older than 2.1.2 predate the field, so check yours with `claude --version`.